A two-person studio making a board-game rulebook generator currently glues cut-off Claude answers together by hand. Before replacing that workaround, the founders want to know how mature the alternative is and which terms govern it.

The Claude Platform feature for picking up an unfinished turn is Resumable Messages: a response ends with a resumption token, and a later request sends that token to resume the turn. The feature is in beta, and its beta header is `resumption-2026-10-08`. Anthropic provides it under the customer's agreement with Anthropic, the Commercial Terms of Service being one example, together with the Beta Services section of the Service Specific Terms. Those two texts are what the founders should read before they send requests with that header.